**The MCP events request that omits `Mcp-Name`**

Because the `Mcp-Name` header is copied from `params.name`, a Streamable HTTP request lacking that field has nothing to put in it. Among the methods of the Model Context Protocol Events extension proposal (SEP-3415, created 2026-10-05), the one in this position is `events/list`, which lists a server's event types and names no single event. The client leaves `Mcp-Name` off that call. The `Mcp-Method` header is unaffected: as on all requests, its value is the JSON-RPC method name, here `events/list`.